Two questions describe default listing of artifacts shared across a Claude organization: is it on, and from what time does it apply? The Compliance API activity feed answers them with different entries in the `updates` array of an organization settings activity. A change to the starting time is reported as `artifact_listed_by_default_since`. A change to the on/off setting itself is a boolean update named `artifact_listed_by_default_enabled`.

```json
{
  "type": "artifact_listed_by_default_enabled",
  "previous_value": false,
  "current_value": true
}
```